Priya trains small models on a Linux workstation and lets Claude Code run her data preparation jobs. She keeps a second terminal open to watch free memory and types a warning to Claude whenever the number drops.

Claude Code can deliver that warning itself. On Linux and WSL, in v2.1.304 or later, the environment variable `CLAUDE_CODE_WARN_MEMORY_FREE_GIB` takes a whole number of GiB. When available memory falls below that amount, Claude Code sends Claude a system reminder saying how much is available.

```bash
export CLAUDE_CODE_WARN_MEMORY_FREE_GIB=4
claude
```

Priya has to set it in the environment that launches Claude Code, as above, because Claude Code ignores a copy delivered through the `env` block of a settings file. The reminder is off when the variable is unset, `0`, or not plain digits, so values such as `4G` or `3.5` produce no warning.